Encryption that runs unbroken from Anthropic's back end to a container in your own network is part of Claude Platform's MCP tunnels, a research preview feature. The tunnel's WebSocket stream is itself plaintext, and a second TLS handshake takes place inside it, ending at Anthropic's routing proxy that you run. That layer is inner TLS. The other layer carries the MCP request from the back end to Cloudflare's edge servers (the tunnel edge) and is called outer mTLS.